Two routes carry file-based domain expertise to an agent in Claude Managed Agents (beta). One is a GitHub repository that the session mounts and loads skills from. The other is attaching skills directly to the agent, either Anthropic's ready-made ones for common document work or ones you authored and uploaded to your workspace. Direct attachment is done through the agent's `skills` array, which the C# and Go SDKs name `Skills`.